**From event to checkpoint: the layers of an Access Transparency transparency log**

An Access Transparency event (`anthropic_access` or `cmek_preserve`) passes through several layers before a verifier can prove that it was neither removed nor altered after being committed. The transparency log that holds it is in beta and is read through the Compliance API.

The first layer is the *leaf*, the entry that the log commits to for one event. Leaves use RFC 8785, the JSON Canonicalization Scheme, and a verifier rebuilds the leaf from the event it was served. The first byte of a leaf entry is its leaf version, and one log can hold leaves of more than one version.

The second layer is the *Merkle tree* over all leaves. RFC 9162 supplies the tree algorithm and both proofs. An inclusion proof ties one leaf to the signed root hash. A consistency proof shows that the current log still contains everything an earlier checkpoint covered.

The third layer is what travels over the wire. The log is served as tiles of hashes, entry bundles, and *checkpoints*, which are short signed statements that commit to every entry so far. Their formats come from C2SP tlog-tiles (https://c2sp.org/tlog-tiles) and C2SP signed note (https://c2sp.org/signed-note). Hash tiles are the primary interface, and the proof endpoints are a convenience.

All three layers exist once per organization. A log's *origin* is the fixed string `axt.anthropic.com/<your organization UUID>`, which never changes for the life of the organization. This holds inside a parent-child structure too: every child organization has a distinct log, origin, and saved checkpoint, even when a parent-organization key is what reads them.